A voice-controlled cooking timer runs its replies in fast mode, and the QA workspace's load tests should get only a small slice of that capacity. The developer looks for a separate "fast" category to cap.

Fast mode limits are set on a `model_group`, a set of models that share limits. The Set Workspace Rate Limits endpoint of Claude Platform's Rate Limits API accepts two types there: `fast_itpmca` (input tokens per minute, cache-aware) and `fast_otpm` (output tokens per minute). It accepts them where the list endpoints show them for the organization, so check a list response first. In the Python SDK, with an Admin API key:

```python
client = anthropic.Anthropic()

client.organization.workspaces.rate_limits.update(
    "rlt_01NwFawrTvAijwqn8AjKVBPS",
    workspace_id="wrkspc_01JwQvzr7rXLA5AGx3HKfFUJ",
    limits=[{"type": "fast_otpm", "value": 20000}],
)
```

The first argument is the group's `rate_limit_id`, which differs among organizations. Setting workspace limits is not available on Claude Platform on AWS.